Approach, procedure and timing are the three kinds of decision that Anthropic suggests a user can pass to Claude Fable 5 in Claude Cowork, its agentic AI system for knowledge work. What the three have in common is that each is a choice the person would ordinarily make themselves. Handing such a choice to Claude is what Anthropic's July 2026 guide to the model means by delegating.